**What should one run of my attestation collector do, start to finish? Pseudocode is fine.**

Each run reads the last 4 hours of Security posture activities from the Compliance API Activity Feed, page by page, and keeps only the new ones:

```text
query = activity_types[]=org_security_control_attestation_updated
      & created_at.gte={now - 4 hours}
      & order=asc
      & limit=5000
cursor = null
loop:
  if cursor is null:
    page = GET /v1/compliance/activities?{query}
  else:
    page = GET /v1/compliance/activities?{query}&after_id={cursor}
  for activity in page.data:
    if activity.id is not in stored_ids:
      store(activity)
      add activity.id to stored_ids
  if not page.has_more: break
  cursor = page.last_id
```

The cursor starts as null, so the first request has no `after_id`. `stored_ids` is your own record of activity IDs already saved. The run ends when `has_more` is false; until then, `last_id` becomes the cursor for the next request.